**`iamcredentials.googleapis.com` ingress rule (Claude Tag, Google Cloud identity)**

The ingress rule for `iamcredentials.googleapis.com` applies when a Claude Tag Google Cloud identity connection names a service account and a VPC Service Controls perimeter restricts that API in the service account's project. It lets the federated identity, meaning Claude as accepted by your workload identity pool, ask for credentials for service accounts in the project. IAM still decides which service accounts the identity can act as. The rule admits the identity from any network, so the perimeter won't stop someone who steals its credentials.